**When "double-check your findings" is not enough**

An instruction to verify is just text in a context window, and an agent under context pressure skips it. The same pressure builds when a single agent works through a long list of claims: each source document it reads stays in context, and careful reading turns into skimming. If every claim in a report must really be checked, the verification step belongs in code that always executes. Claude Code provides this through dynamic workflows, scripts that Claude writes to orchestrate subagents and that can be launched from the Python Agent SDK, at the price of higher token use.